Two clients that edit the same Claude Managed Agents agent at once can overwrite each other's changes. To prevent this, a client reads the agent's version number from a create or retrieve response and sends it back with the edit. A mismatch with the server's current number makes the call fail instead of overwriting. The number goes in the `version` field (format int32, minimum 1) of the beta Update Agent request, `POST /v1/agents/{agent_id}`. A client that leaves the field out gets an unconditional update.